Amara has set up several specialist helpers in Claude Code, one for tests and one for reviews among them. She asks a teammate who decides which helper gets a given job: does she have to name one each time, or does Claude choose?

Both routes exist. The helpers are subagents, AI assistants that handle discrete tasks and return results to the main agent. Anthropic's guide "Skills explained" (March 5, 2026) says each subagent operates with its own configuration, in which the user defines what it does, how it approaches problems and which tools it can access. Claude automatically delegates tasks to appropriate subagents based on their descriptions, so the description Amara writes for each helper is what the automatic choice rests on. When she wants a particular one, she can explicitly request that specific subagent.